The bid/no-bid reference of `customer-inquiry-intake`, a Claude for Manufacturing skill, identifies two degradations, meaning situations in which the recommendation runs with an input missing. One is the absence of a capability profile, the record of materials, processes, size envelope, demonstrated tolerance capability and certifications captured during `onboarding`. The other is the absence of cost history, which comes from closed work orders. In both situations the recommendation has to state the gap openly and may not stay silent about it.